**Briefing: what Anthropic says Claude does in API integration work**

*Document:* "How to integrate APIs seamlessly", published by Anthropic on October 27, 2025.

*Tools covered:* Claude.ai, a web interface where developers paste API specifications and ask questions, and Claude Code, an agentic terminal tool that works inside the development environment.

**Explaining authentication.** A developer who needs to understand how an API authenticates requests is advised to paste its documentation into Claude.ai and ask specific questions about the requirements. The article says Claude explains OAuth2 flows, token refresh cycles (how expiring access tokens get renewed) and header requirements in plain language.

**Designing for rate limits.** AI tools like Claude, the article states, analyze API specifications and suggest patterns suited to the particular API. It names backoff strategies (waiting before retrying), request queuing patterns and circuit breaker implementations (halting calls to a service that is failing).

**Choosing how updates arrive.** Webhooks push events to the integrator, while polling has the integrator ask repeatedly. Given a specific use case and the API's constraints, Claude can recommend either approach or a hybrid strategy that combines both methods.

**Writing the client.** Code generation belongs to Claude Code. The developer describes the integration they are trying to build, and the article says Claude Code produces clients that have proper error handling and production-ready authentication flows. One sample request it gives is "Build OAuth2 flow for Google Calendar with automatic token refresh".